Digital signs in a ski resort show three-line snow reports from `claude-opus-5-6`. The screens are small, so neither an introductory sentence nor a free-form paragraph will fit. The developer used to write the report's first words as a final `assistant` message, but this model rejects such a prefill with a 400 error.

For a format that isn't schema-following JSON, the Messages API alternative is the system prompt, sent in the request's `system` field. It can describe the layout and ask for a direct answer to drop the preamble:

```python
system = "Give the report directly. Write three plain-text lines: depth, conditions, open lifts."
```

The `messages` array then ends with a `user` message. A prefill guarantees how a response starts, and a system prompt instruction doesn't. The sign software therefore inspects the returned text, for example by counting its lines, before displaying it.